**Q: So I've fired off several Claude requests at once and now I have a pile of separate analyses. How do I turn them into one answer?**

Add an aggregator step, the last stage of a parallelization workflow (the pattern of splitting a task, running the pieces simultaneously, and combining the results). Once you have received all the individual results, make one final request to Claude. That request passes in all the specialized analyses and asks Claude to compare them and make a final recommendation. In a material selection app, for instance, the metal, polymer, ceramic, and composite analysis results all feed into this single aggregator request, which returns the final material recommendation.